**`workspace_changed_concurrently` (Claude API, beta Workspaces endpoints)**

`workspace_changed_concurrently` is an error code returned by the Claude API's beta organization Workspaces endpoints, and it comes with HTTP status 409. It reports that another request changed the Workspace, so the request receiving the error left one setting as it is. That setting is the one named in `field`. The error carries a `details` object whose type is `BetaWorkspaceChangedConcurrentlyErrorDetails`.

```
HTTP status 409
error_code: "workspace_changed_concurrently"
details: BetaWorkspaceChangedConcurrentlyErrorDetails
```